After adding a new tool to a sample customer support agent, a QA engineer reruns the free offline check and sees no errors. She wonders whether that proves her addition works.

It does not. In the support-desk example of the GitHub repository anthropics/single-agent-loop-kit, the offline check uses a stand-in model selected with `KIT_MODEL=fake`:

```bash
KIT_MODEL=fake python3 evals/run_eval.py --variant smoke
```

That stand-in follows keyword rules written for the app as it ships. It cannot choose a tool or a route that a change adds, so after a change an offline run only shows that the old paths still work. The example's runbook says that unit tests with a scripted model are how to exercise a new path before paying for a live run, so she covers her new tool that way first.